**Which plans get Claude Code contribution metrics?**

At launch on January 29, 2026, Anthropic made contribution metrics available in beta to Claude Team and Enterprise customers. Those are the two plans it named in the announcement. The feature measures Claude Code's impact on a team's velocity by tracking pull requests merged and code committed with and without Claude Code assistance. Within a Team or Enterprise organization, the numbers appear in the Claude Code analytics dashboard, which workspace admins and owners can access, once the organization has connected GitHub.